**Reference: The Tools in the Subtext Connector**

Subtext is a session replay product for AI agents. Its Claude marketplace listing names fifteen tools, and their names fall into two families, one prefixed `review-` and one prefixed `privacy-`.

**Review family (six tools)**

- `review-list-sessions`
- `review-open`
- `review-summary`
- `review-zoom`
- `review-snapshot`
- `review-close`

Subtext gives agents session tools that they call directly. With them an agent opens a session, jumps to a moment, and inspects and compares state. The listing claims that these tools are purpose-built so that agents traverse dense session data efficiently, spending fewer tokens than a general agent would if it were pointed at raw replay.

**Privacy family (nine tools)**

- `privacy-create`
- `privacy-delete`
- `privacy-list`
- `privacy-promote`
- `privacy-propose`
- `privacy-url-list`
- `privacy-url-create`
- `privacy-network-list`
- `privacy-network-create`

The listing describes Subtext's privacy features as "built for production" and divides them into two kinds. The first is a set of precision tools with which agents mask or exclude sensitive fields. The second is a set of agent-friendly DLP (data loss prevention) scanning tools, offered over MCP, the Model Context Protocol through which agents call external tools.

**Reading the names**

Five of the privacy tools carry a single verb after the prefix: create, delete, list, promote and propose. The remaining four come in two pairs, with a list tool and a create tool under `privacy-url-` and the same two under `privacy-network-`. Privacy tools therefore outnumber review tools in the connector, nine to six.